User profile attribution, which ties a Claude request to an end customer through a `uprof_` ID, has a pitfall on Amazon Bedrock and Vertex AI. On both platforms a request can succeed without that success confirming that the ID matches a profile. Treat the response as the outcome of the request only, not as validation of the ID. The value to send is the one returned when the profile was created and stored on the customer record.